**Q: I thought adding `:?` to the variable always clears Claude Code's dangerous `rm` check. But I set `D=$(pwd)`, used `"${D:?}"`, and it's still flagged. What gives?**

The `:?` guard makes the shell stop when a variable is unset or empty, and your variable isn't empty. Claude Code flags a variable that the same command assigns from a directory-printing substitution, as in `D=$(pwd); rm -rf "$D"`, because the value can name your working directory or repository root. A `"${D:?}"` guard doesn't clear that check, so rewrite the `rm` with a literal path.

A literal path is also the fix when the flagged `rm` has a glob or trailing slash under a variable that is normally set, such as `$HOME`.